A team enables the Compliance API, reuses an older Admin API key, and finds that it cannot read the Activity Feed. The cause is the order of events, since Admin API keys created before the Compliance API was switched on have no ability to read that feed. Creating a fresh Admin API key fixes it, and a Compliance Access Key is the alternative. Either credential then reads Access Transparency events, Anthropic's record of its personnel viewing covered content.